**Claude Tag schedules and timezones**

Claude Tag schedules run in UTC. For that reason, a Slack message that asks @Claude to set up a recurring post should name the timezone along with the day and hour. A weekly campaign metrics digest, for example, is requested with the wording "every Monday at 9am Eastern" and not a bare "9am". The named timezone tells Claude which local time the team means.